**Q: I like following IAPP and law-firm blogs. How does the feed-watching skill in claude-for-legal's regulatory-legal plugin handle those compared with the regulators themselves?**

The `reg-feed-watcher` skill treats them as secondary sources, meaning they report on regulatory action without being the primary source. It names IAPP, FPF, Hogan Lovells, Covington, Lexology, JD Supra, Artificial Lawyer, LawSites and similar commentators or aggregators. Their items carry a `[secondary source]` tag in addition to the feed-name tag:

```
[IAPP Daily Dashboard] [secondary source]
```

When such an item describes a regulator action, Claude is also told to add a "→ Trace to primary" note in the digest. The note links to the regulator's site if known, and otherwise reads "find on <regulator>.gov before relying".